Leading banks, brokerages and data providers are the three groups that one financial news company names as trusting its global newsroom. The same newsroom produces the real-time news that the company's MCP server delivers through a plugin in the Claude marketplace. This claim of trust is made by MT Newswires, in the description on its own plugin page.